A router that spreads traffic over Claude Haiku 5.5, Claude Sonnet 5.5 and Claude Opus 5, and wants no thinking before any answer, can share one effort ceiling but needs two off values. The ceiling is `high`: none of the three accepts more effort with thinking off. For the Haiku 5.5 and Opus 5 routes, the Claude API expects `{"type": "disabled"}` in `thinking`. The Sonnet 5.5 route needs `{"type": "between_tools"}` there.